Zocks Advisor Intelligence is a plugin listed in the Claude marketplace for financial advisors. It contains seven skills, all built exclusively on Zocks' structured meeting intelligence. The plugin has one strict prerequisite: each skill requires the Zocks MCP connection and refuses to run if that connection is absent. Uploading meeting transcripts does not satisfy the requirement, and no other connector can take the place of the Zocks one.